Samir's coding-course agent runs the test suite dozens of times per lesson, and he is tired of approving the same command. He also notices that opening project files never asks him anything, though he wrote no rule for that.

Both observations involve the allow rules step, fifth in Claude Agent SDK permission evaluation. Claude Code checks `allow` rules from `allowed_tools` and settings.json and approves most matching calls, though some exceptions exist. The same step approves calls that need no rule, such as a file read inside the working directories or a read-only Bash command. That explains the silent reads.

For the tests, he adds a scoped rule in Python:

```python
allowed_tools=["Bash(npm test *)"]
```

Matching calls are auto-approved, provided no hook, deny rule, or ask rule catches them earlier. The TypeScript option is `allowedTools`.